**Client-side fallback middleware and thinking blocks in other turns**

The client-side refusal fallback middleware (beta) in the Claude SDKs retries a refused request on a different model. Thinking blocks in history turns that have no `fallback` block, meaning turns with no marked model handover, pass through the middleware unchanged. The Claude API then drops the ones that the fallback model can't read.